**Claude Enterprise tunnel: I entered my password and the connector still isn't connected. Did I miss a step?**

*I typed my SSO credentials on our identity provider's page, then closed the window when it asked about permissions. I figured logging in was the whole thing.*

You stopped halfway. Checking OAuth sign-in for an MCP server that Claude reaches through an MCP tunnel takes two actions from the member: you sign in, and you approve access. claude.ai shows the connector as connected after you have done both. Go to your own connector settings in claude.ai on a device that can reach the authorization endpoint, connect the connector again, and complete the approval this time. If it still doesn't show as connected, look up the symptom in the sign-in troubleshooting entries.